A roofing contractor's scheduling assistant returns no readable reply whenever a crew lead asks about the day's conditions. The developer posts the conversation once and expects a finished answer. The Claude Messages API accepts a conversation and gives back Claude's next message, and that message can be a tool call, meaning a request to run a function that the developer described. One answer then needs two requests. The first response carries the call, and the API does not send the follow-up on its own: the developer's code builds request two out of response one. It repeats the first body, appends the response's `content` as an `assistant` message, and appends the function's output in a `user` message. In Anthropic's weather example on `claude-opus-5-6`, the first response stops with `stop_reason: "tool_use"` and the second delivers the text with `stop_reason: "end_turn"`.